All-Staff 101 sessions are 30–60 minute workshops in an organization's Claude Cowork training program. Every attendee completes a real delegation-style task before the session ends, meaning a task handed to Claude to carry out. The task should produce a deliverable, not just a chat response. The Claude Cowork interface and file access are covered in the context of completing that task, not taught as standalone steps.